The overnight earnings run and a due-diligence questionnaire are longer jobs that an investment firm can hand over by stating a goal. The work proceeds across files and the browser with every step shown, and tasks can be set to run on a schedule. Anthropic's guide "The AI investment firm" describes this as Claude taking on tasks as an agent, in its chapter "The Claude stack on the buy side."